**Briefing: Lovable's session at Code with Claude**

Fabian Hedin, Cofounder and CTO (chief technology officer) of Lovable, gave a Code with Claude session titled "How Lovable vibecodes production software at scale". His subject was the set of systems Lovable built to run Claude reliably at consumer scale. The session's page on claude.com offers a recording.

*The argument.* The session description opened by separating two tasks. It claimed that "vibecoding a beautiful, working prototype is easier than ever", where vibecoding refers to building software by prompting an AI model. It then claimed that running a platform that non-developers use to ship production software "is a different engineering problem". The contrast turned on two things: the output is production software, not a prototype, and the people shipping it are not developers.

*The scale.* One figure accompanied that argument. According to the description, software built on Lovable was serving more than 600 million monthly sessions (written as "600M+") at the time of the talk. The number counts sessions served each month by the software built on Lovable.

*How the parts fit.* The description moved from the claim about prototypes and production, to the usage figure, to Hedin's walkthrough. His talk addressed the second of the two tasks, namely what Lovable had built so that Claude would run reliably on a platform whose software served traffic of that size.